Boilerplate, repetitive code and simple CRUD operations stay with Claude even when a session is set up for interactive learning. Configuration or setup code is treated the same way, as is any obvious implementation that offers no meaningful choice. This is the rule in Anthropic's learning-output-style plugin, which has Claude write such code itself and not request it from the user.